On a teammate's laptop, the recipe-scaling agent for a meal-kit business reaches the company's model gateway as planned. On the lead developer's machine, the same Docker Compose stack for self-hosted Claude Managed Agents seems to ignore the address and credential in `.env`. Months ago, she exported a personal API key in her shell profile for another project.

Values in the shell override the ones in `.env`. When the server is pointed at a gateway through `ANTHROPIC_BASE_URL`, `ANTHROPIC_API_KEY`, or `ANTHROPIC_AUTH_TOKEN`, those variables belong in `.env`, not in the shell. To stop stray shell values from winning, put an `env -u` prefix that unsets all three in front of each `docker compose` command:

```bash
env -u ANTHROPIC_BASE_URL -u ANTHROPIC_API_KEY -u ANTHROPIC_AUTH_TOKEN docker compose up -d
```

After a change to `.env`, use `docker compose up -d` as shown, because a restart doesn't reread the file.